# Modeling a customer's ZDR status in your own database

A single "has ZDR" flag is too coarse for a company that offers zero data retention (ZDR) on Claude to its customers ("end customers"). A few separate fields, named however you like, track the process more faithfully.

**Basis of eligibility.** This field decides what you write to `efs_edc_20261119` in the `policy_attestations` of the customer's Claude user profile (beta `platform-efs-attestation-2026-11-05`):

| Basis | Value to send |
| --- | --- |
| Matched against Anthropic's eligibility list | `{"type": "list", "eligibility_list_id": "elst_..."}` |
| Meets criteria that Anthropic approved in writing | `{"type": "policy"}` |

The second value is rejected with `400` when your organization has to name a list version.

**List version, date, and result.** Store these for every list match. The `elst_` ID that you send must be the version the customer was compared with.

**Marked.** Setting the mark attests to Anthropic that you established eligibility in the way that your terms require. When the terms require records, you are also declaring that you hold them, and Anthropic might audit them. It makes sense to block the marking step until the earlier fields are filled in.

**Traffic moved.** This becomes true once the customer's requests go through the workspace with ZDR. The sequence is to check that ZDR access is on, then mark, then move.

**May be told.** Derive this field from the others. It is true only when access is on, eligibility is recorded, the profile is marked, and the traffic has moved. Until then, nobody should tell the customer that ZDR applies.